A ticket on a trivia-night platform's board reads "old question packs are wiped after one hour: done." The C# developer closed it after giving each PDF sent to Claude a time limit, and plans to describe the behavior that way in the product notes.

That wording claims more than the setting offers. In the Claude Files API, `ExpiresInSeconds` on the C# SDK's `FileUploadParams` sets when a file expires, from 3,600 to 7,776,000 seconds after upload, and a message that references an expired file fails. Expiry is not a guaranteed-deletion control. Before relying on it for data handling, she should read the File expiration documentation for the Files API on platform.claude.com.

```csharp
FileMetadata pack = await client.Files.Upload(new FileUploadParams
{
    File = new BinaryContent
    {
        Stream = File.OpenRead("round-one.pdf"),
        FileName = "round-one.pdf",
        ContentType = new("application/pdf"),
    },
    ExpiresInSeconds = 3600,
});
```

The call runs on SDK 12.41.0 or later with no beta header.